**Worked example: two tenants on the Kubernetes hosting tier**

Anthropic's claude-cookbooks repository includes a Tier 3 example that hosts a Claude Agent SDK agent on Kubernetes, with one pod per session. Requests pass through a gateway whose code is in `gateway/`: `main.py` is the FastAPI app that routes and reaps, `k8s.py` manages pod lifecycle and the standby pool of warm pods, and `proxy.py` relays SSE (server-sent events). The directory also has its own `requirements.txt` and `Dockerfile`. A sibling directory, `egress-proxy/`, contains just `nginx.conf` and a `Dockerfile`.

Suppose an operator defines two tenants:

```bash
kubectl -n claude-agent create secret generic gateway-tenants \
    --from-literal=GATEWAY_TENANTS="$(openssl rand -hex 16):tenant-a,$(openssl rand -hex 16):tenant-b"
```

Each bearer token in `GATEWAY_TENANTS` now maps to one tenant. If tenant-a creates a session, tenant-a owns it. Should tenant-b send a request to that session with its own valid token, the gateway answers with a 403.

Now suppose tenant-b's token must be replaced or withdrawn. The example has no mechanism for that, because the tokens are a static map with no issuance, rotation, revocation or per-tenant RBAC (role-based access control). It is not a real identity provider (IdP). The README's instruction is to swap the gateway's `authenticate()` function for your IdP; the ownership checks don't change.

The gateway that performs these checks is also not hardened. It runs as its stock image's default root user, as do Redis and nginx. The hardening budget went to the agent pods because they are the ones running model-driven code, and the README advises locking down the remaining services to your organization's baseline before production.